Nothing changed in a wholesale bakery's production planner except the model, which went from Claude Sonnet 5.5 to Claude Sonnet 5.6. The developer wants a fair before-and-after comparison of the oven schedules and wonders whether both runs used the same settings.

They did not, because the planner's requests never set `effort`, so each model applied its own default. Claude Sonnet 5.5 defaults to `high`, with recalibrated effort levels. Claude Sonnet 5.6 defaults to `medium`. Swapping the model therefore dropped every request from `high` to `medium` without any other edit.

To keep the earlier level, the developer sets `effort` to `high` explicitly on the Sonnet 5.6 requests. The recent Opus models sit at the lower default too: Claude Opus 5.5 and Claude Opus 5.6 both use `medium` when a request leaves effort unset.